A bulleted list reading "caching, batching, smaller model: big savings" is all that a brewery's tasting-notes tool has for a cost plan. The co-founder cannot tell which items risk quality or how solid any claim is.

The ranked shortlist in a Claude API cost-optimization report answers both questions with four required columns:

```
Lever | Type (free win / tradeoff) | Savings ceiling | Data source (measured / usage logs / code estimate)
```

The lever is the change itself. Its type is free win when it lowers cost without lowering output quality, as prompt caching and batch processing do, and tradeoff when it exchanges cost for intelligence, as model choice does. The data source says whether the figure was measured, taken from usage logs, or estimated from code. The savings ceiling appears only in the unit tier that this data supports.